The Anthropic CLI, `ant`, can be installed by script, by Homebrew or from source:

```sh
# Linux, WSL and macOS, no sudo
curl -fsSL https://platform.claude.com/install/ant.sh | sh

# macOS with Homebrew
brew install anthropics/tap/ant

# From source, Go 1.26.11+
go install github.com/anthropics/anthropic-cli/v2/cmd/ant@latest
```

The script covers three systems and needs no sudo. The Homebrew route is for macOS. Building from source requires Go 1.26.11 or newer. Each route delivers the same tool, a shell client that exposes every Claude API resource as a subcommand.